Carrying over the old effort level and output cap unchanged skips part of a move to Claude Opus 5.6. Compared with Claude Opus 5, 4.8 and 4.7, for example, Claude Opus 5.6 has a lower default effort. Whatever model your Messages API code started on, run it at several effort levels and reconsider the limit on output tokens. The migration checklist names these steps "Test several effort levels" and "Revisit your output token limit."